**Worked example: Three upgrades to the Claude Ultra plan**

Three individual subscribers decide to upgrade to the Claude Ultra plan. Their billing outcomes differ because of how they subscribed and which billing address they use.

**Amara: annual Pro, same address.** Amara paid for a year of Claude Pro and has most of it left. Her remaining balance is greater than her Ultra price, and she buys Ultra with the billing address already used for her Pro subscription. Both conditions for a credit are met, so her account receives a credit for the remaining balance, which goes toward future subscription costs.

**Jonas: annual Pro, new address.** Jonas also holds an annual Pro plan, but he moved and his billing address is different now. The credit requires the Ultra billing address to match the previous subscription's address. Because his has changed, Jonas needs to cancel Pro, wait for the subscription's end date, and then start a new Ultra subscription with his new address.

**Priya: subscribed through Google Play.** Priya's subscription runs through Google Play. When she upgrades, she is charged the full price of Ultra at that moment. The unused value of her previous plan is converted into extra days on Ultra, so her renewal date falls a few days later than a full month after the upgrade.